An IT administrator at a marketing agency removed a departing designer from the agency's Claude organization at noon, then wrote to the vendor of an asset library connector to ask how long the designer's connection could still work. Ben, the vendor's developer, had to answer.

The agency connects staff through Enterprise Managed Auth, available on Claude Team and Enterprise plans, using Claude-issued assertions: signed JWTs that Claude itself issues and exchanges at Ben's authorization server for access tokens. When a user is removed from the customer's Claude organization, Claude stops signing Claude-issued assertions for them. Access tokens already issued stay valid, so the token lifetime bounds how long that user keeps access.

Ben's tokens last one hour, which makes one hour the longest the designer's access can continue. The short lifetime doesn't interrupt remaining staff, because Claude exchanges a new assertion at expiry without user interaction.